**Q: Suppose Claude asks to add text after line 40 of a 12-line memory file. I was going to clamp it to the end silently. Fine?**

The recommended behavior is an error that reports the valid range. For the `insert` command of the Claude API memory tool, an out-of-range `insert_line` gets this string, where `{n_lines}` is the file's line count:

```text
Error: Invalid `insert_line` parameter: {insert_line}. It should be within the range of lines of the file: [0, {n_lines}]
```

In your case it would name `40` and end with `[0, 12]`. The command's other recommended error covers a missing file: `"Error: The path {path} does not exist"`. To flag either one as a failure, set `is_error` to `true` on the tool result and put the message in `content`.